Suppose an engineer adds a new piece of code that reacts when something happens in a practice shop, and it crashes on its first run. He wants to know whether the crash is allowed to block the other reactions. Such a piece of code is an event handler, and tinyshop, the made-up shop in Anthropic's claude-cookbooks repository, covers the case in rule 22 of `RULES.md`. One failing event handler never stops the others, and every handler that is subscribed when an event is published gets it exactly once. If his crash kept another handler from running, or made one run twice, the code breaks that rule.

The same "Messages" heading holds two email rules. A customer who opted out gets no email of any kind (rule 21), and no digest is sent when nothing is pending (rule 23).